**Q: Only a couple of people in our org can't auto-connect to an MCP server, and everyone else is fine. Can the activity feed tell me if it's something about their accounts?**

It can, if the server uses Claude-issued auth, the mode where Claude issues the identity assertion. Find those users' `mcp_server_managed_auth_token_exchanged` activities in the Compliance API feed (`GET /v1/compliance/activities`). When `error_type` is "identity_assertion_refused", `error_subtype` holds a reason code, and three of the codes concern the user:

- "not_org_member": the user's membership in the organization could not be confirmed.
- "email_missing": the user's account has no email address.
- "email_unsupported": the user's email address has a non-ASCII character.

Other codes exist and more may be added over time, so handle an unrecognized value as a generic failure.